After adding a wildcard host to a firewall list, a contributor named Marcus sees an automated check turn red on his pull request to claude-code-action. He wants to know what the check looks for.

The check is `.github/workflows/workflow-hardening.yml`. It examines jobs that run the Claude Code action or mention `ANTHROPIC_FEDERATION_RULE_ID`, and it fails when such a job lacks the egress-firewall runner (`runs-on: ubuntu-24.04-firewall`) or auto permission mode (`--permission-mode auto` in `claude_args`). It also fails when the allow list, `.github/egress-firewall.yaml`, is missing, is empty, is not `mode: enforce`, or names a host with `*`. That last condition caught Marcus, so he replaces the wildcard entry with hosts that contain no `*`, following the file's header.

The check has a blind spot: it cannot see a job that calls Claude another way. New workflows therefore need checking by hand as well.